**`ANTHROPIC_BASE_URL` with a logging proxy**

`ANTHROPIC_BASE_URL` can be pointed at a proxy you control so that the requests Claude Code sends in a Claude Agent SDK session pass through it. If the proxy logs request bodies, you can read what Claude received, including system reminders, the context Claude Code adds to the conversation that the SDK message stream leaves out. In TypeScript, pass it through the `env` option and spread `process.env`, because `env` replaces the inherited environment:

```typescript
import { query } from "@anthropic-ai/claude-agent-sdk";

for await (const message of query({
  prompt: "Review this authentication module",
  options: {
    env: { ...process.env, ANTHROPIC_BASE_URL: "<your proxy URL>" }
  }
})) {
  if (message.type === "result") console.log(message.subtype);
}
```